A security researcher is probing an unfamiliar MCP server and wonders whether a tool result stuffed with escape sequences could redraw his screen. He also spots a `␛` symbol in one result.

That symbol is deliberate. `mcpdo`, the experimental MCP Inspector connection client, makes server-controlled text safe for the terminal. In human-readable output, which covers results, elicitation prompts (questions a server asks mid-call) and daemon errors, control characters are swapped for visible stand-ins, and ESC becomes `␛`.

When he needs the values unaltered, he uses JSON output:

```bash
mcpdo @my-server tools/call echo message:=hi --format json
```

Here control characters are escaped as `\uXXXX`. The server still cannot rewrite the terminal, and the values are unchanged once parsed.